The escalation-flagger component of the Commercial Legal plugin for Claude routes a contract issue to the right approver and drafts the ask, meaning the request that goes to that approver. It decides where the issue goes according to the escalation matrix, which is kept in this file:

`~/.claude/plugins/config/claude-for-legal/commercial-legal/CLAUDE.md`